An owner of several apartment communities suspects that some of them are lagging behind nearby competitors, and he wants to see whether rents are rising faster in other parts of the metro. His analyst points him to Yardi Matrix, a plugin for Claude whose marketplace listing says it can benchmark portfolios against their markets. The plugin includes five market and portfolio tools:

- `market_analysis`
- `portfolio_market_comparison`
- `best_demonstrated_practice`
- `Portfolio_Performance_Benchmark_Comparison`
- `Rent_Growth_Submarket_Comparison`

The first three names are lowercase, while the last two capitalize each word. Going by the names, `portfolio_market_comparison` and `Portfolio_Performance_Benchmark_Comparison` match his question about lagging properties, and `Rent_Growth_Submarket_Comparison` matches his question about rents in different parts of the metro.